`local-agent-mode-sessions/.../memory/` is where Claude Desktop on third-party (3P) stores memory, inside its application-data directory. The folder has two parts: an instructions file named `CLAUDE.md`, and a nested `memory/` subdirectory. That subdirectory contains Markdown notes that Claude writes about the user's preferences, projects, and feedback.